**Picking a Claude model without guessing**

Which Claude model should handle a given job? The Claude Platform 101 course answers with a test instead of a hunch. The developer takes examples from their own work, runs a simple evaluation on them, and considers the trade-off between cost and latency. On the Claude Platform, the candidates in that comparison are four models: Fable, Opus, Sonnet and Haiku.